While wiring up caps for a weather-alert writer, a developer spots the same `rlt_` string in two Claude responses under two field names and wonders which one the update call expects.

Either works. In the Claude Rate Limits API, a rate limit group's ID is the entry's `id` in the organization rate limits listing and the entry's `rate_limit_id` in the workspace listing. A value such as `rlt_01NwFawrTvAijwqn8AjKVBPS` taken from either one fills the last segment of `POST /v1/organizations/workspaces/{workspace_id}/rate_limits/{rate_limit_id}`. The nested `group.id`, which starts with `rlg_` in the responses, is a separate field and isn't the value to pass.

If the developer later manages a second Claude organization, the lookup has to be repeated there, since these IDs differ among organizations. Both listings and the update need Admin API credentials, and the update isn't available on Claude Platform on AWS.